After every tool result, a library's interlibrary-loan helper fires an extra request that asks the model to think about what came back. The developer built this workaround because Claude Opus 4.5 on Claude Models on Google Cloud (Google managed) showed no reasoning between catalog lookups. A second copy uses Claude Haiku 4.5 on Microsoft Foundry (hosted on Anthropic).

Interleaved thinking, which is reasoning between tool calls, covers this need. On both platforms, Messages API support for Claude Opus 4.5 and Claude Haiku 4.5 is in beta. These two models interleave only when two things are combined: extended thinking, which is deprecated, and the beta header `interleaved-thinking-2025-05-14`.

The developer can use both together, or switch to a model with Available status on both platforms, such as Claude Opus 5.5 or Claude Haiku 5.5. On those models it is on by default as part of adaptive thinking.